The destination model decides which migration instructions a Claude API developer should read. Claude Platform arranges this guidance per model, so the relevant document is the guide for the target model. An agent assisting with the move first retrieves the list of per-model guides and then fetches the matching one. The list is the Migration Guide page:

```bash
curl https://platform.claude.com/docs/en/about-claude/models/migration-guide.md
```